**The `scope` field of a `wag` credential**

`scope` sits inside the `auth` object of a `wag` credential, the vault credential for workload authorization grants (beta) in self-hosted Claude Managed Agents. Its value is a space-separated list. When the field is omitted, the authorization server's rules set the access. If the authorization server is Keycloak, always set `scope`.

```json
"auth": {
  "type": "wag",
  "mcp_server_url": "https://mcp.example.com/tickets",
  "scope": "tickets:read"
}
```